# Questions about the resource design of srt-proxy

srt-proxy runs the HTTP proxy of Anthropic's Sandbox Runtime by itself and sends each request to an external process, the decider, for a verdict.

**Does srt-proxy buffer traffic when one side is slow?**
No. It applies backpressure: the client's upload is held back by a slow upstream, and the upstream's response is held back by a slow client. Bun's HTTP server for a handed-in connection goes on reading a paused request and reports room to write while its socket's queue grows, so under Bun the proxy pauses the socket and watches the queue itself.

**Why is there a bound on request bodies held for the decider?**
The `body` frame that delivers a request body to the decider is not chunked, which is a known limitation. The whole body travels in one frame, up to the largest permitted `max` (the size limit on a body the decider sees) of 32 MiB, or about 43 MiB as base64. The proxy keeps the body and the frame until the decider has read it.

**What does a new host name cost during TLS termination?**
It costs a signature. All leaf certificates share one key, so no key is generated for a new name, and srt-proxy keeps certificates for the 256 names used most recently.

**Who is affected when a client takes every slot?**
Only that client is affected, because the proxy serves a single sandboxed client.

**Can the limits be changed?**
In srt-proxy they are fixed. The Sandbox Runtime's full sandbox mode sets the tunnel cap through `network.tlsTerminate.maxTunnels` and the TLS handshake deadline through `handshakeTimeoutMs`.